The individual responses of a beta message batch reach Rust code as a `JsonlStream<BetaMessageBatchIndividualResponse>`, not as a `Page`. They are served by the endpoint `GET /v1/messages/batches/{message_batch_id}/results`. In the Anthropic Rust SDK, the call that reads them is `client.beta().messages().batches().results`, which expects a `BatchResultsParams` argument and hands back the stream when it is awaited.

```rust
// results_params is a BatchResultsParams
// awaiting yields JsonlStream<BetaMessageBatchIndividualResponse>
client.beta().messages().batches().results(results_params).await
```